**`auth.claude.com` can lag behind the Claude Console**

`auth.claude.com` handles linking in Claude Platform OAuth linked billing (beta), and it may need a few minutes to pick up a change that you save to your app in the Claude Console. A code exchange that failed with `unauthorized_client` can therefore fail again just after the setup is fixed. Wait, then retry with the same authorization code. That code lasts 5 minutes, and once it has expired the customer must go through approval again.